**Windsor.ai Ads and Marketing Data: An Overview**

Windsor.ai Ads and Marketing Data is a plugin listed in the Claude marketplace on claude.com. It lets users analyze advertising and marketing data in three places: Claude, Cowork and Claude Code. The data is reached through Windsor.ai, which connects to the platforms that hold it.

Nine platforms lead the plugin's description. Instagram, TikTok, YouTube and Facebook Pages are social and video platforms. Meta Ads, also called Facebook Ads, and Google Ads are advertising platforms. Google Analytics 4, Search Console and Google Business Profile complete the group. Data from all nine can be analyzed in Claude, Cowork and Claude Code.

For reporting, the listing names campaigns, keywords, search terms, quality score, impression share and ROAS. The last of these abbreviates return on ad spend, a measure that compares the revenue from advertising with the amount spent on it. A marketer working with Google Ads data, for example, could ask for a report on keywords and search terms together with impression share.

The plugin is not limited to reading data. According to its listing, it can also make changes on many of the sources that Windsor.ai connects. The word "many" sets a limit on that claim, since it does not extend to every source. A platform whose data can be analyzed through the plugin is therefore not necessarily one on which changes can be made.